# Working with Claude Science projects once they are in Claude

Claude Science began as a standalone desktop app and is now a beta feature inside Claude. People who used the app bring their projects over at claude.ai/move-claude-science. Several rules apply to that work afterward.

**Where it runs.** Claude Science is used in chats, either in Claude on the web or in the Claude desktop app. Claude Code isn't an option for now, because Claude Science plugins don't work there yet.

**Who sees it.** A project that you add is private to you until you share it. Team and Enterprise plans have an additional condition: the project is stored in your organization's account, and the organization may be able to access it, for example through data exports.

**Getting files out.** Open the project on claude.ai or in the Claude desktop app and select **Files** or **Context**. Choose whichever of the two labels your screen shows. After you open the file, select the **Download** icon. The download doesn't work for every file type, and `.exe` and `.js` files are among those that can't be downloaded.

**Using your own API keys.** Plugins can list sites for which members may save their own API keys. In an organization, an admin permits this by turning on **API keys for plugins** in **Organization settings > Capabilities**. A saved key works only for code that runs in the cloud. Code runs in the cloud by default in Claude Science, but a saved key isn't available to code that runs elsewhere, such as on your own computer or a connected cluster.